The `tags` object carries user-set labels, such as a cost code, on local sessions returned by the Claude Compliance API for Claude Enterprise organizations. Local sessions are those running on users' machines. The object is `{}` in cases such as these:

* The session's latest retained Claude API call had no tags.
* That call was made in a claude.ai project.
* The session's organization isn't eligible for tags.
* The session's organization uses a customer-managed encryption key.